A new professor with no earlier exams on record leaves nothing to base a pattern forecast on. In that situation a law student should get a direct statement that no forecast is possible, followed only by a list of the subjects covered, drawn from the syllabus. This fallback is written into exam-forecast, the skill of the law-student plugin in Anthropic's claude-for-legal repository.